A communications volunteer at a youth football club has found a plugin in the Claude marketplace for making match-day graphics and putting them online. Before Saturday's game, he wants to know whether anything else has to be set up for it to do the work.

The plugin is Orshot, and its listing names a companion piece: it works with the Orshot connector, which is found at this address:

```
https://mcp.orshot.com/mcp
```

Setup has two steps. He adds the connector, and he signs in. The listing gives the reason for both: they let the plugin's skills design, render and post. With the connector added and his sign-in complete, the Orshot plugin can make the club's social posts, carousels, videos, ads and PDFs from Orshot templates, then post and schedule them.